An agency account manager is preparing a proposal for a client who wants to know how their site appears in AI answers. He needs to list, item by item, what the Claude plugin he plans to use can do.

Atlan's "AEO Skills: AI Visibility Audit and Reports" plugin (AEO means answer engine optimization) includes six skills:

- `aeo-audit` audits one page of the user's own site.
- `ai-citation-tracker` tracks whether AI assistants cite the site or name the brand.
- `ai-crawler-check` checks which AI crawlers robots.txt allows.
- `ai-visibility-setup` sets up a watchlist, reminders and a schedule.
- `daily-ai-visibility-report` rechecks watched pages and says what changed.
- `weekly-ai-visibility-report` reports on citations, brand mentions and whether past fixes worked.

He can map each line of the proposal to one of these six skill names.